A trade analyst reopens an old feed reader and sees that his subscriptions to the US sanctions office and to an EU cybersecurity agency have both gone quiet. The Regulatory Source Catalog for the reg-feed-watcher skill, in Anthropic's claude-for-legal regulatory-legal plugin, explains both gaps. The RSS feed for OFAC Recent Actions (`https://ofac.treasury.gov/recent-actions`) was retired in January 2025, and email is the supported channel. ENISA, which the catalog lists for cybersecurity and NIS2 guidance, discontinued its RSS feeds, and a new subscription mechanism was pending when the catalog's URLs were verified in May 2026; until it launches, email alerts are the only option. To bring such email into reg-feed-watcher, the catalog says newsletter forwarding requires a Gmail/Outlook MCP integration. Otherwise the analyst can check manually through the skill's "manual entry" path.